# Incident write-up: a monitoring client loses its event stream on self-hosted Claude Managed Agents

**What happened.** A monitoring client followed a session on a self-hosted Claude Managed Agents server that ran with default limits. Its event stream closed after ten minutes with no events. Later, with many viewers watching the same session, an attempt to open one more stream returned a `429` error.

**The first fix was wrong.** An operator raised `limits.stream_idle_timeout` (`CMA_LIMITS__STREAM_IDLE_TIMEOUT`), and the closures continued. That setting concerns model calls. It is how long a model call's response can deliver nothing, `5m` by default, before the server gives up that attempt.

**Cause of the closed stream.** Client streams follow `limits.event_stream_idle_timeout` (`CMA_LIMITS__EVENT_STREAM_IDLE_TIMEOUT`). The server closes a client's stream once it has gone that long without an event. The default is `10m`, and the value must be greater than zero.

**Cause of the `429`.** `limits.max_streams_per_session` (`CMA_LIMITS__MAX_STREAMS_PER_SESSION`) allows `64` open streams by default. The count is kept on each server and covers one session together with its threads. Unlike the idle timeout, this setting accepts `0`, which means no limit.

**Timeouts ruled out.** Two more settings came up in the review, and neither one governs client streams:

- `limits.model_call_timeout` (`CMA_LIMITS__MODEL_CALL_TIMEOUT`) gives one model call `20m` by default, retries included, and then the server cancels it.
- `limits.mcp_call_timeout` (`CMA_LIMITS__MCP_CALL_TIMEOUT`) gives one MCP tool call `4m` by default, and then the server gives it up.

**Actions.** The team returned `limits.stream_idle_timeout` to `5m`, lengthened `limits.event_stream_idle_timeout`, raised `limits.max_streams_per_session` in the settings file, and restarted the server.